Color Palette Generator, the Claude plugin made by Pagespool, carries the developer tier "Verified" on its claude.com marketplace listing. The listing explains the label in these words: "Verified plugins come from developers whose identity Anthropic has verified." The tier therefore concerns who the developer is, and in this case the developer named on the listing is Pagespool.